**Routing with and without an e-signature tool: a comparison**

The /signature-request skill in the Legal Productivity Plugin (anthropics/knowledge-work-plugins on GitHub) has a four-step workflow. It accepts the document, runs the pre-signature checklist, configures signing, and then routes for signature. Only the last step branches, and the branch depends on whether an e-signature tool is connected. The skill refers to that tool by the placeholder `~~e-signature` and points readers to CONNECTORS.md to check which tools are connected.

| | Tool connected | No tool connected |
|---|---|---|
| What is created | The signature envelope or request | A signing instruction document |
| How the document is prepared | Signing fields and order are set, and any required initials or date fields are added | It is provided formatted for wet signature (signing by hand) or manual e-sign |
| Last listed action | Send for signature | List all signers with contact information |

In the connected case, the skill's instructions to Claude end with sending the request. In the unconnected case, they contain no sending action, and Claude is instead told to produce the instructions, the formatted document and the contact list.

The skill defines a single output template, headed "Signature Request" followed by the document title. That report records the document's type (MSA, NDA, SOW, Amendment and so on), the parties and the number of pages. It marks the pre-signature check as PASS or ISSUES FOUND, lays out a signing configuration table with the columns Order, Signer, Email and Role, lists the CC recipients, and closes with a status and next steps.